Ninety-nine percent (99%) of one open-source project's codebase was implemented with Claude Code, Anthropic's customer story on Classmethod reports. The Japanese cloud integrator built the project to serve its own development workflows and made it an open-source project. Its name is "rulesync," and the story cites it among the results of Classmethod's use of Claude Code.